An audiobook producer's backend has a rule that a cautious engineer added: manuscripts must always be uploaded first and never attached directly to a request, on the guess that only uploaded files get the company's encryption key.

That workaround isn't needed. With customer-managed encryption keys (CMEK) on Claude Platform, files and attachments are encrypted with the customer's key whichever way they arrive, either sent inline with a request or uploaded with the Files API. The engineer can pick the route that suits each manuscript.

The customer's key also covers message content and the data that the Batch API and the Skills API store at rest, so batch jobs over many chapters are included. The exception is timing: anything written before the key took effect stays encrypted with Anthropic's key.